Three colleagues each favor a different AI model for a new feature, and the machine learning lead who must decide wants a method that rests on more than opinion. She reads how Vanta makes the choice.

Vanta, the trust management platform, selects AI models with what it calls an "eval driven framework", where an eval is an evaluation test. According to its Claude case study, Vanta runs extensive tests with golden datasets, the reference data used for those tests, to find the best solution for a specific customer problem. Vanta applied the method when it evaluated models for its remediation instructions feature, which tells customers how to fix failing compliance tests. Iccha Sethi, Vanta's VP of Engineering, said Claude outperformed other models by approximately 15% on that use case, which focused on generating Terraform outputs.